**My Python wrapper catches exceptions from the Messages API. Is that where I find out that Claude Opus 5.6 blocked a prompt for safety reasons?**

Look at the response object itself. When the safety classifiers on Claude Opus 5.6 decline a request, the response carries `stop_reason: "refusal"`, so test that field before you use the reply. In Python:

```python
response = client.messages.create(...)

if response.stop_reason == "refusal":
    # Handle refusal appropriately
    pass
```

To learn what kind of refusal it was, read `stop_details.category`, which holds the refusal category. The spelling depends on the SDK language: Java and PHP use `stopDetails.category`, while C# and Go use `StopDetails.Category`.